`RevealAccountComplianceReviewItem` and its three companions (`RevealAccountComplianceReviewCases`, `RevealAccountComplianceReviewNotices`, `RespondToAccountComplianceReviewCase`) are account-scoped IAM actions on Claude Platform on AWS. They authorize the Safety Cases API for reviewing messages flagged by automated safety monitoring, and a statement granting them uses `Resource: "*"`. No policy can confine them to the cases of a single workspace or a single region. Anyone who receives them should therefore be trusted with the whole organization's Safety Cases and flagged messages.